**Extending a Zoom RTMS app from meetings to webinars**

An app that already holds Zoom's RTMS meeting scopes still needs more before it can read webinar data. It keeps those meeting scopes and adds four others: webinar audio is covered by `webinar:read:webinar_audio`, webinar video by `webinar:read:webinar_video`, webinar transcripts by `webinar:read:webinar_transcript`, and webinar chat messages by `webinar:read:webinar_chat`. The instruction to add these "in addition to meeting scopes" is given by the partner-built Zoom plugin's RTMS webhooks reference in anthropics/knowledge-work-plugins.